**Worksheet: estimating the AWS side of Enterprise Frontier Safeguards**

Complete this before setting up Enterprise Frontier Safeguards (EFS, in beta) on Claude Platform on AWS.

**Part A: who bills what**

| Line item | Billed by |
| --- | --- |
| EFS itself | No one; Anthropic doesn't charge for it |
| Storage in your bucket | Your cloud provider |
| Reads and writes | Your cloud provider |
| Key operations | Your cloud provider |
| Network transfer, where applicable | Your cloud provider |

Anthropic reads from and writes to your bucket out of its own regions, and that can influence the network transfer line.

**Part B: two region decisions**

1. *Amazon S3 bucket region: ________.* Pick from the supported AWS regions; Anthropic recommends `us-east-1`. Decide this, along with the cloud account that holds the bucket, before you start.
2. *Workspace **AWS region**: ________.* Anthropic recommends `us-east-2`, which avoids network transfer costs. You may choose otherwise, but the workspace keeps its region for good.

The two recommended values differ, so don't copy one answer into the other blank.

**Part C: lead time**

Does your AWS organization block outside accounts with resource control policies (RCPs)? If yes, request an exception for Anthropic's AWS account early. Date requested: ________.

**Part D: who creates the billed resources**

A cloud admin creates the bucket and a key by running a setup file from the Claude Console, and the same file gives Anthropic access. An Organization Admin then works in the Claude Console to connect the bucket and attach any key. Cloud admin: ________. Organization Admin: ________.